**Where the cause of a setup failure is recorded**

To learn why setup stopped on a Claude Enterprise MCP tunnel, read the setup component's log. Helm operators run `kubectl -n mcp-tunnel logs job/mcp-tunnel-setup`. Docker Compose operators translate the Helm wording as they read: files in `data/` appear as keys of the `mcp-tunnel` Secret, while `TUNNEL_ID` and `TUNNEL_DOMAIN` from `.env` appear as `tunnel.id` and `tunnel.domain`. When 401 or another status comes after `registering certificate`, choose the fix by that status. The line that carries the cause is `init failed`.